A two-person team makes a tool that grades pull requests for a coding bootcamp. Their agent server runs under Docker Compose, and they want GitHub tokens added to requests on the way out instead of sitting in the sandbox.

That takes the egress gateway of self-hosted Claude Managed Agents, the `cma-egress` proxy, which is off by default. From the directory that contains `docker-compose.yml`, append two lines to `.env` and start the stack:

```bash
echo 'CMA_EGRESS__ALLOWED_HOSTNAMES=api.github.com' >> .env
echo 'COMPOSE_FILE=docker-compose.yml:docker-compose.egress.yml' >> .env
docker compose up --build -d
```

`CMA_EGRESS__ALLOWED_HOSTNAMES` names the hosts that the gateway connects to, and several hosts are separated by commas. The `COMPOSE_FILE` line loads the gateway's own Compose file. From then on, sandboxes reach only the listed hosts, so the team should include every host that its agents download from.